`updateConfig()` in Anthropic Sandbox Runtime (srt) cannot change the loopback mode on Windows (alpha), and neither can a setting given for a single command. The loopback mode decides whether sandboxed commands reach `localhost` services. Both kinds of attempt are refused the same way as a session that asks for a mode other than the installed one, with the code `wfp_loopback_mismatch`. Calling `reset()` and then `initialize()` re-checks the mode.